**Multiagent setup, Claude Managed Agents. Subagents pinned to `"us"`, workflow agents left unpinned. OK?**

That mix isn't allowed. In Claude Managed Agents (beta), the `multiagent` field lets an agent hand work to other agents, and its `subagents` and `workflows` settings each have a `predefined_agents` list. The geo rule covers the agent itself plus every agent in both of those lists as one group.

Two arrangements are valid. In the first, all of them carry the same `inference_geo` pin in their `model` objects, for example `"us"` everywhere or `"global"` everywhere. In the second, none of them has a pin. For your setup, either pin the workflow agents and the main agent to `"us"` as well, or remove the pin from every agent involved.